**Q: I'm new to this. Can you walk me through what the exam-forecast skill does, in order, once I hand over old exams?**

After loading your plugin configuration, the exam-forecast skill in Anthropic's claude-for-legal law-student plugin works in four stages. First, it takes in the past exams and confirms the sample size. Second, it analyzes each exam on its own for format, subject coverage, question style, fact-pattern density and recurring traps. Third comes a cross-exam analysis of what is stable and what varies. Fourth, it combines those patterns with the current syllabus into a forecast covering subject weights, format, professor hobby horses (topics the professor keeps testing) and study emphasis. The forecast is then written to a file.